Existing branch protection and required checks do not have to be replaced when a team adopts Anthropic's pull request review, fix, and approval product, since it works alongside them. Per repository, admins decide how thorough reviews are (Quick, Standard, or Deep) and when they happen, and they can set spend limits as well. These admin controls are part of Claude Ship.